# Review comments on a Claude for Government identity plan

A tenant administrator drafted an operations plan. Each quoted line is followed by the reviewer's comment. SCIM is the protocol that pushes directory users and groups to Claude for Government.

> "Store a break-glass password for single sign-on outages."

Claude for Government has no local break-glass account or stored password. Primary Owners and tenant administrators request a single-use link with **Email me a sign-in link** on the web portal's sign-in page, with or without single sign-on connected.

> "Request that link with any mailbox."

Once the tenant has a verified domain, the address must be on a verified domain; before that, only tenant administrators can get a link. Seeing **Check your email** doesn't prove that one was sent.

> "Skip SCIM and use group mappings."

Group mappings, provisioning rules, and group-specific settings all need SCIM, since they act on pushed directory groups. Without SCIM, an organization owner can still assign seat tiers, which set model access and usage limits, on the Users page.

> "Warn staff that typing an alias creates duplicates."

It doesn't. Identity comes from what the identity provider returns. A separate identity there with its own email address does get its own account when routing rules place it.

> "To rotate the SCIM token, revoke it, then make a new one."

Reverse this, because revocation is immediate. Several tokens can be active: generate one, update the provider, confirm a sync succeeds, then revoke the old one.

> "Directory deactivations always apply."

For an active account not yet linked to its directory entry, requests to deactivate, delete, or change the email are refused with a 409 error. Resend after linking or, for someone who has left, after an Owner deactivates the account.